`chain-seams.md` is a shared guide in Anthropic's Small Business plugin, stored at small-business/shared/chain-seams.md in the anthropics/knowledge-work-plugins repository. It covers defects that appear only when a command runs end to end, at the seams, meaning the joins between skills. The guide says these defects share one shape: a figure that is true in one skill's world is carried into another skill's world and read as true there too. It describes this as the same mistake as the one in `absent-is-not-zero.md`, "one level up." In that file's case, a hole in the data was read as a fact about the business.